`async_tools`, when enabled on a Claude Managed Agents session, frees the agent from blocking on its tool calls. While a call is still running, the agent can carry on with other work and can answer messages you send it. A session that lacks the option behaves differently: after the agent makes tool calls, it does nothing else until those calls have results. The option belongs to a session from the start, so a session has async tools only if it was created with them.